**Q: We're moving our Zoom bots to OBF tokens, and each token needs a user and a meeting. How do we work out which user goes with which meeting?**

Your app has to maintain that mapping itself. An OBF (On-Behalf-Of) token is tied to one attending user and one meeting ID, and the bot-authentication reference in the partner-built Zoom plugin says you must map users to their meetings. It names two ways to do so.

The first is the Zoom Meetings API, through `GET /users/{userId}/meetings`. The second is a calendar integration that parses meeting invites from Google Calendar or Outlook.